Estimating a project for a translation agency, a freelancer cannot put a number on one line: setting up an environment where Claude can view a desktop subtitle editor and click around in it. He has never seen all the pieces working together.

A working example exists. The feature is the computer use tool, which gives Claude screenshot, mouse and keyboard control while the developer's application runs every call in an environment it controls. The `anthropics/claude-quickstarts` repository on GitHub contains `computer-use-demo`, a complete Docker-based reference implementation for getting started with it:

```
https://github.com/anthropics/claude-quickstarts/tree/main/computer-use-demo
```

Running and reading that demo gives the freelancer a full implementation to base his estimate on before he adapts anything for the subtitle editor. The estimate should also include time for review, because Claude's computer use actions and logs always need careful checking.